`values.yaml` and the name `mcp-tunnel` are what the Helm commands assume during removal of a Claude Enterprise MCP tunnel, unless a step says otherwise. An install created under another install name uses that name in place of `mcp-tunnel` in each step and command. Docker Compose commands run in the install's deployment directory. Both stopping the stack and deleting credentials are repeated for every install, each with its own cluster context, name and directory.